**Q: My app uploads phone photos of receipts straight to Claude at full camera quality. More pixels can only help, I figured?**

They also carry a latency cost. Images are part of the input, and on the Claude API each uncached input token adds to time to first token (TTFT), the delay before the response starts. Sending images at the resolution the task needs is one of the ways to trim that input.

The target is what the task needs, not the smallest possible image. For receipts, that means a resolution at which Claude still reads the line items correctly. Resizing changes what the model sees, so test candidate resolutions on your eval. It helps speed where the first-token wait matters; where the whole task's duration matters, less input mostly saves cost.